A burst of new GitHub pull requests in one Claude organization can explain why one of them has no `claude-pr-steward-watching` label. When Claude Code's PR Steward has recently started on a large number of pull requests, another one can be left without it. You can ask for it by hand with a `@claude steward` comment, and you repeat that request at a later time if the label doesn't show up.